**Probing ahead by adding one**

A developer of a genealogy site tries to discover new log entries by taking the highest position seen, adding one, and asking for a proof. The `404` looks exactly like the one returned for a just-served event, so the code waits for it to clear.

Those two cases differ even though the responses match. In the beta Access Transparency transparency log, the Compliance API's inclusion endpoint returns `404` whenever the latest checkpoint (the signed commitment to all entries so far) does not cover `leaf_index`. If the index came from an event the Activity Feed served, the condition is transient: a covering checkpoint is published shortly, so retry after a short delay. For an index the feed never served, nothing promises that coverage ever arrives. The response does not reveal which case applies, so the code has to track where each index came from.